The incident brief workflow of the `/brief` skill in Anthropic's legal plugin (anthropics/knowledge-work-plugins) has three steps: Claude accepts the incident topic or description, rapidly scans all connected sources, and compiles an actionable brief. Email supplies communications about the incident, and chat supplies real-time discussions and escalations. Documents supply relevant policies, response plans and insurance coverage, while the calendar shows scheduled response meetings. The CLM (contract lifecycle management system) yields affected contracts, indemnification provisions and insurance requirements.